Margin is rarely a single number, since a particular customer or job type may differ from the usual figure. The Claude for Manufacturing plugin handles this with one JSON shape: `default` holds the usual margin, while `by_customer` and `by_job_type` hold the exceptions. In the plant profile it looks like this:

```markdown
- **Margin rules:** confirmed `{"default":0.32,"by_customer":{"EXAMPLE-AEROSPACE":0.28},"by_job_type":{"prototype":0.45}}` - given by Pat Doyle, 2026-10-02
```

The same JSON applies when the rules are stored in the environment variable `MFG_MARGIN_RULES`.